Three findings sit in an independent security researcher's notes after a week spent probing how Claude.ai connects to outside tools, and she wants to know whether they are the kind Anthropic asks to hear about. The security policy of the anthropics/claude-ai-mcp GitHub repository, which concerns MCP (Model Context Protocol) integration in Claude.ai, names the security issues that should be reported. They include vulnerabilities in Claude.ai's MCP Connector, authentication or authorization bypass in MCP integrations, and data exposure through MCP tools or resources. She compares each note with those three categories. A finding that matches goes to Anthropic's responsible disclosure program at https://www.anthropic.com/responsible-disclosure, since the policy asks that vulnerabilities be kept out of public GitHub issues.